The "Last Mile" is an internal metric that Sett, a maker of AI-powered playable ads, developed to measure how much human work remains after AI completes its portion of a task. Sett applied it in comparative tests against other leading models before choosing Claude, with Opus 4.5 becoming its core model. CTO Yoni Blumenfeld said: "Our 'Last Mile' metric confirmed that Claude's output required the least amount of refinement to reach a finished state."